A travel agency's Claude agent asks, in one turn, first for a fare lookup and then for a booking that an employee must approve. The developer's service handles approvals first: it sends the approval, blocks until the server acknowledges it, and only then turns to the lookup. Sometimes it hangs.

Both functions are custom tools in Claude Managed Agents, executed by the agency's service. Waiting is correct for the booking itself. After a `user.tool_confirmation`, the server echoes the `allow` on the stream, and running the tool only after the echo avoids calls that an interrupt closed.

The echo, however, can wait for the turn's earlier calls. The service was holding the lookup until the echo came, while the echo was waiting on the lookup. The fix is to answer earlier calls with their `user.custom_tool_result` without waiting for the echo, and to hold back only the approved booking.